Following up on money owed starts with knowing which invoices are unpaid, which are overdue and what balances remain outstanding, and then writing to the customers involved. Both steps can happen in a Claude chat: the user views those figures and has a payment reminder drafted per customer. The tool that offers this is the Zoho Books plugin, whose Claude marketplace listing groups these abilities under receivables tracking.